**Q: With 44 skills in Anthropic's Small Business plugin, I assume I have to learn all the skill names before it's any use. Right?**

A: No, there is nothing to memorize. You tell Claude what you need in plain words, and it picks the right skill and walks you through it. Anthropic's README for the plugin gives three sample openers: "I'm stressed about making payroll," "a customer is angry," and "who owes me money?" None of them names a skill. Each one simply describes the owner's situation, which is enough for Claude to choose among the Small Business plugin's skills.